When should an Android app that embeds Zoom meetings through the Meeting SDK switch to a custom UI? Only after joining or starting a meeting is stable. Until then, the default/full UI is the one to choose. This sequencing is advice from the Meeting SDK Android 5-Minute Preflight Runbook, found in the Zoom plugin for Claude in the anthropics/knowledge-work-plugins repository on GitHub.